The team behind a sports trivia chatbot wants to compare two setups: one where the model may run wherever capacity exists, and one where it runs only on machines in the United States. They need to know which choices the Claude API offers.

The Messages API has a parameter for this, `inference_geo`, which can be added to any `POST /v1/messages` call on Claude 4.6 and later models. It takes two values:

| Value | Behavior |
| --- | --- |
| `"global"` | The default. Inference may run in any available geography for optimal performance and availability. |
| `"us"` | Inference runs only in US-based infrastructure. |

The team's comparison maps onto those values directly. One group of calls sends `"global"` and the other sends `"us"`. Because the choice applies to a specific request, both groups can come from the same application code, as long as the workspace allows both geos.